`client.beta.files.upload` and the `resources` parameter of `client.beta.sessions.create` together hand a local file to a Claude Managed Agents (beta) session. The upload runs first and returns an object whose `id` identifies the file. Session creation comes second and lists that ID as `file_id` in a resource of `type: "file"`, with a `mount_path`. In the TypeScript SDK, for `data.csv`:

```typescript
import fs from "fs";

const file = await client.beta.files.upload({
  file: fs.createReadStream("data.csv"),
});

const session = await client.beta.sessions.create({
  agent: { type: "agent", id: agent.id, version: agent.version },
  environment_id: environment.id,
  async_tools: { type: "enabled" },
  resources: [{ type: "file", file_id: file.id, mount_path: "/data.csv" }],
});
```